The comparable companies table, or comps table, in the Task 5 report of the initiating-coverage skill must include a statistical summary. That summary shows five values: the maximum, the 75th percentile, the median, the 25th percentile and the minimum. The skill's Report Assembly reference, in Anthropic's anthropics/financial-services repository, abbreviates them as max/75th/median/25th/min and counts a comprehensive comps table with this summary among its success criteria.